"Package and Present" is a conditional step in skill-creator, the skill for building and improving skills in the anthropics/claude-plugins-official repository. Claude first checks whether it has access to the `present_files` tool and skips the step if it does not. With the tool available, Claude packages the finished skill into a `.skill` file:

```bash
python -m scripts.package_skill <path/to/skill-folder>
```

After packaging, Claude directs the user to the path of the resulting `.skill` file so they can install it.